# Predict the outcome: five edits under the Anthropic Terraform provider

Each case describes a starting point and an action. `deletion_protection` is the provider's argument that refuses to destroy or replace a resource.

**1. An `anthropic_skill` has protection on. Its block is deleted.**
The plan fails and nothing is destroyed. The provider takes the setting from state, so protection outlives the block, which `lifecycle { prevent_destroy = true }` would not do.

**2. One apply is meant to turn protection off and destroy an `anthropic_workspace`.**
It can't do both. State still shows protection as on, so switching it off has to be applied first.

**3. A configuration change would replace a protected resource.**
The plan fails. That makes three triggers for a failed plan: a replacing change, a deleted block and `terraform destroy`.

**4. On Claude Managed Agents on Amazon Bedrock, protection is off for an agent and a memory store, and `terraform destroy` runs.**
The `anthropic_beta_bedrock_agent` is archived permanently. The `anthropic_beta_bedrock_memory_store` is deleted, and so is any `anthropic_beta_bedrock_memory` in the configuration. Bedrock agents and memory stores both have deletion protection, so with it on, the plan would have failed.

**5. The `advisor` setting is removed from an `anthropic_beta_agent`'s `multiagent_20261001` object.**
The advisor setting doesn't change, because the agent holds on to its current value. `subagents` and `workflows` behave the same way. To turn the setting off, write it explicitly:

```hcl
multiagent = { multiagent_20261001 = { advisor = { disabled = {} } } }
```